**Got `thread_unsupported_request` bubbling up from the SDK thread helper. Is the chat dead, or is there a setting?**

There's a setting. The Messages API can refuse message threads (a beta feature), for example for an organization with HIPAA readiness enabled, and by default that error reaches your code. Create the helper with `"continue_unthreaded"` and it sends that turn, and every later one, without the `thread` field instead.

The option is `unsupported_request_behavior` in Python:

```python
thread = client.beta.messages.thread(
    model="claude-opus-5-6",
    max_tokens=16000,
    unsupported_request_behavior="continue_unthreaded",
)
```

In TypeScript, pass `unsupportedRequestBehavior: "continue_unthreaded"` to `client.beta.messages.thread({...})`. The setting also drops `thread` when a continue request returns `thread_not_found` again right after a replay.